Two founders disagree about their new editor plugin, built with the Claude Agent SDK. One wants to write the agent's instructions from scratch; the other wants to reuse Anthropic's. In the plugin, Claude edits files in the user's repository while the user reads the output as it streams and redirects it.

The deciding question is how closely the agent resembles Claude Code, which is a coding agent operating in a repository with a human watching streaming output and steering the work. Their plugin matches that description, so if Claude Code's defaults are what they want, the `claude_code` preset applies. It supplies the Claude Code prompt, including tool guidance and safety rules:

```typescript
systemPrompt: { type: "preset", preset: "claude_code" }
```

The further a product drifts from a CLI or IDE-like coding tool with a human steering, the stronger the case for writing its own system prompt.